To see complete tool output in Claude Code where truncated summaries would otherwise appear, use the `verbose` setting. To fix the view that every session opens in, whether focus, verbose or default, use `viewMode`. The two overlap, and the conflict has a set outcome: if `verbose` and `viewMode` are both present, `viewMode` wins. User, project, local and managed settings files all accept the pair.